**Q: Finally! After fixing the forward proxy, my rerun of MCP tunnel setup in Claude Enterprise passed. Can I close the ticket?**

Not yet. A passing rerun clears the failed setup, and the work around it is still open. As soon as setup passes, revoke any setup token and check the tunnel's certificate authorities. An Owner revokes tokens under **Setup tokens** on the tunnel's page.

Next, go back to the install or procedure that failed and finish it. If you reached the rerun by following a repair, complete the rest of that repair afterward. Then run the tunnel client's `doctor` command, which shows how the client connects to Anthropic, to confirm that it uses the forward proxy.